While a customer waits for Claude's answer, the example insurance support chatbot displays their own message and an "Eva is thinking..." indicator in the assistant bubble; Eva is the example assistant's name. The Python code reserves a slot with Streamlit's `st.empty()` and writes the finished reply there as Markdown. That reply comes from `chatbot.process_user_input(user_msg)`, a method of the SDK-wrapping `ChatBot` class, and the sequence starts when `st.chat_input` returns text:

```python
if user_msg := st.chat_input("Type your message here..."):
    st.chat_message("user").markdown(user_msg)
    with st.chat_message("assistant"):
        with st.spinner("Eva is thinking..."):
            response_placeholder = st.empty()
            full_response = chatbot.process_user_input(user_msg)
            response_placeholder.markdown(full_response)
```